An AWS organization policy can block Anthropic from a customer-owned Amazon S3 bucket used for Enterprise Frontier Safeguards (EFS, in beta). One policy that refuses Anthropic is enough to produce every failed check when **Test setup** in the Claude Console says Anthropic could not assume the verify role. Look for such a policy once you have confirmed that the deployment and the dialog's command were correct. When a policy is responsible, the setup files need no change.